# How to Add a Connector or an Extension to Claude

Tools are linked to Claude in one of two ways, and each has its own starting point. A remote connector links a tool through the web. A desktop extension links a tool through the Claude Desktop app. Decide which kind you need, then follow the matching steps.

## Adding a remote connector

1. Go to the connectors page or to the Connectors Directory.
2. Browse for the tool that you want.
3. Add it.

A tool taken from the Connectors Directory comes in as a remote connector. You can use it on all Claude surfaces, meaning web, mobile, Cowork, Claude Desktop and Claude Code.

## Installing a desktop extension

1. Open Claude Desktop.
2. Go to Settings.
3. Select Desktop app.
4. Select "Manage" next to Extensions.

If your copy of Claude Desktop shows the older Settings layout, the path is shorter: go to Settings and then Extensions. An extension installed by either path runs locally and is available in Claude Desktop and Claude Code, not on web or mobile.

## Choosing where to start

Someone who wants a tool from the Connectors Directory starts at the directory or the connectors page and has no extension to install. Someone who wants Claude to work with a tool on their own machine starts in the Settings of Claude Desktop.